One shared function builds every Claude request at a bicycle-parts marketplace. The developer now wants to run 20,000 compatibility notes through it overnight at a lower price, and she wonders how much of the function has to be rewritten.

Very little does. The Message Batches API, which processes many Messages requests asynchronously, supports nearly all features of the Messages API, and that includes most beta features. Her job is to strip out the short list of things that a batch request can't carry:

- `stream`
- `speed`
- `fallbacks`
- `server_timeout_minutes`
- `max_tokens: 0`

Async tools aren't available in a batch either. If her function turns on `stream` for the live site, the batch path must leave it out. The `max_tokens` parameter itself remains usable, since only the value 0 is unsupported.